A film production company opens a Claude project for each shoot, and a script labels it with the production's name seconds later. Some of those calls failed with `404`, so a developer wrapped all of them in an endless retry loop. Now the script hangs whenever an ID contains a typo.

With project tags in the Admin API (beta, header `ce-project-tags-2026-10-09`), a `404` on one project or one tag key means that the API can't find it, and the first step is to check the ID. One exception exists: a project created moments ago can return `404` for a short time. That request should be sent again, and the script has to do it, because the SDK doesn't retry it.

The loop should therefore apply only to projects that were just created. Any other `404` error for a project shouldn't be retried, so the script can report it and move on.